**Can Claude give me a graph I can play with inside the chat?**

*Q: Is there any way to get a plot I can actually poke at in Claude, or does it only answer in text?*

Yes. In a chat on Claude.ai, Claude can build an interactive blank canvas directly in the conversation. For linear regression, that might be an empty scatter plot: you click to place points, drag any of them, and the fitted line responds as you move things. Because you supply the data yourself, you can break the fit on purpose and see what changes. To get it, describe what you want to handle, for example by saying you'd like to mess with the data points and watch what happens to the line.